Average tools per message is the metric for verifying parallel tool use on the Claude API. It is the total number of `tool_use` blocks (Claude's tool call requests) divided by the number of assistant messages containing at least one such block. Messages without any tool call are excluded from the calculation. If parallel calls are working, the result should be greater than 1.0.